Blank values are the trouble spot in a museum membership system's checker for Anthropic access records. Its helper function turns every missing value into `""`, and another pass drops empty keys altogether.

Both habits produce the wrong bytes for the Access Transparency transparency log (beta), the append-only signed log in the Compliance API where each event is hashed as a leaf. A required field, such as `workspace_id` or `reason_code`, is always present in the leaf. If the Activity Feed leaves it out, or serves it as `null`, the leaf holds `null`. If the feed serves an empty string, the leaf holds the empty string, because `""` and `null` are distinct values. In Python, the safe lookup is the first line:

```python
value = event.get("workspace_id")          # missing or null -> None, "" stays ""
value = event.get("workspace_id") or None  # wrong: turns "" into null
```

This rule covers required fields only. Optional fields are never `null` in a leaf.